Batch pricing for Claude Haiku 5.5 depends on the length of each request's prompt. The Batch API processes requests asynchronously at a discount. For prompts up to 100,000 tokens, it charges $0.05 per million input tokens and $0.25 per million output tokens. For prompts over 100,000 tokens, it charges $0.25 per million input tokens and $1.25 per million output tokens. Prompt length counts all input tokens, including prompt cache reads and writes, and each request is priced on its own.